**Telling the Claude.ai skill sharing settings apart**

Lukas, a developer at a logistics company, wrote an alert for changes to how colleagues pass skills around in Claude.ai. It matches a single string, and it stayed silent when an administrator changed sharing for groups.

The Compliance API feed at `GET /v1/compliance/activities` reports these changes under separate update types inside the `updates` array of a `ClaudeOrganizationSettingsUpdated` activity. The skill sharing setting appears as `claude_ai_skill_sharing_enabled`. Organization-wide sharing appears as `claude_ai_skill_sharing_org_enabled`, and group-based sharing as `claude_ai_skill_sharing_group_enabled`.

```json
{
  "type": "claude_ai_skill_sharing_group_enabled",
  "previous_value": false,
  "current_value": true
}
```

Lukas needs to match all three names. The rest of his code can stay shared, since every one of these entries has a `previous_value` and a `current_value` that are boolean or null.